**Shift handover note: `529` on writes, self-hosted Claude Managed Agents (Docker Compose)**

To whoever picks this up next:

Requests that write data started returning `529` late in my shift. On a Compose install, each session keeps its files in a Docker volume, and those volumes share one disk with the PostgreSQL database, so I ran `df -h` straight away. Had there been room, I would have retried, since the server might only have been under load. The disk is full. PostgreSQL can stop within minutes in that state, and once it does, reads fail along with writes.

The recovery has six stages, in this order:

1. Choose the volume of a session nobody needs.
2. Stop the containers.
3. Copy the volume's files, if wanted.
4. Delete the volume permanently.
5. Restart the database.
6. Keep the disk from filling again.

Stages 1 and 2 are done. I picked the volume from `docker system df -v`, where session volumes are named `<project>-ws-<session-id>`. I located its container with `docker ps --filter label=cma-server.session=<session-id>` and ran `docker stop`. Don't go looking for it, because stopping it also removes it. Any other session that is filling the disk needs the same treatment.

The owner wants the files kept. Copying through a container fails on a full disk, so on this Linux host read the volume directly and write to another disk:

```bash
(umask 077 && sudo tar \
  -C "$(docker volume inspect -f '{{.Mountpoint}}' <volume-name>)" \
  -cf - . > <file-on-another-disk>)
```

Check the copy before you run `docker volume rm <volume-name>`. That command frees the space and deletes the files for good. Stages 5 and 6 are still open.